**Our organization stores its data outside the US. Before I build secret rotation on the Claude Tag API, is there a catch?**

Yes, and it affects that plan directly. Some organizations can't add or update Claude Tag Bundle credentials through the API. They're called organizations with restricted changes, and they include ones that store data outside the US.

Rotating a secret is a credential update, so the restriction covers it, along with changing a credential's name, hosts, or paths and adding new credentials. This limit is separate from the other requirements for the Claude Tag API, which is in beta, is available to Claude Enterprise organizations only, and needs an Enterprise Admin API key with `write:claude_tag` to make changes.